**Just clicked Create on a Compliance Access Key. What now?**

*There's a long string on screen in claude.ai. Can I close this and grab it tomorrow?*

Copy it before you close anything. The full secret, which begins with `sk-ant-api01-`, is displayed a single time. Save it in your secrets manager straight away, and keep it out of source control and SIEM forwarder configuration.

To try the Compliance API shell samples, set the key as the environment variable that they read:

```bash
export ANTHROPIC_COMPLIANCE_ACCESS_KEY=sk-ant-api01-...
```

Replace the `sk-ant-api01-...` placeholder with your actual secret. The cURL examples then pick the key up from `$ANTHROPIC_COMPLIANCE_ACCESS_KEY`.